Where you test from matters when a Claude Enterprise MCP tunnel's proxy can't reach an MCP server. The place to stand is the proxy's pod or container. From there, look at three areas: the host and port that the route points to, name resolution through DNS, and whatever firewall rules or network policies apply. This is the procedure for two proxy log messages, `upstream connection failed` and `DNS lookup failed`. If the checks lead you to edit a setting, apply the change afterward.